`docx-js.md` is a skill file in the Resume Generator demo of Anthropic's claude-agent-sdk-demos GitHub repository, stored at `resume-generator/.claude/skills/docx/docx-js.md`. Titled "DOCX Library Tutorial", it teaches how to generate .docx files with JavaScript or TypeScript using the `docx` library. Its opening instruction is to read the entire document before starting, since critical formatting rules and common pitfalls are covered throughout. The file warns that skipping sections may result in corrupted files or rendering issues.